`-32601` and `-32602` are the JSON-RPC error codes that legacy Model Context Protocol (MCP) servers commonly return for an unknown request received before the `initialize` handshake. They are common but not guaranteed: the error is implementation-defined, and some legacy servers give no response. Under the stdio transport of specification 2026-07-28, a client probing with `server/discover` MUST NOT key its fallback to `initialize` on one specific code.